**If a site is down when Claude tries to fetch it, does my whole Messages API request die? I was about to add logic that resends the conversation.**

The request survives. An error in the web fetch tool still produces a 200 (success) response from the Claude API, and the failure is described in the response body. Claude is given the error result and carries on with the turn.

To detect the failure, look through the response content for a `web_fetch_tool_result` block whose `content.type` is `web_fetch_tool_result_error`, then read `error_code`:

```json
{
  "type": "web_fetch_tool_result",
  "tool_use_id": "srvtoolu_a93jad",
  "content": {
    "type": "web_fetch_tool_result_error",
    "error_code": "url_not_accessible"
  }
}
```

Here `url_not_accessible` means that an HTTP error prevented the content from being fetched. A fetch that worked has `content.type` set to `web_fetch_result` instead.